**`ClaudeAgentOptions(env=OTEL_ENV)` for OpenTelemetry in Python**

`ClaudeAgentOptions(env=OTEL_ENV)` passes telemetry variables to the Claude Code CLI that the Python Claude Agent SDK runs. The dictionary below enables all three signals: metrics, log events, and traces, which are in beta and need the enhanced telemetry flag. Data travels over OTLP using `http/protobuf` while the loop consumes the response stream.

```python
import asyncio
from claude_agent_sdk import query, ClaudeAgentOptions

OTEL_ENV = {
    "CLAUDE_CODE_ENABLE_TELEMETRY": "1",
    "CLAUDE_CODE_ENHANCED_TELEMETRY_BETA": "1",
    "OTEL_TRACES_EXPORTER": "otlp",
    "OTEL_METRICS_EXPORTER": "otlp",
    "OTEL_LOGS_EXPORTER": "otlp",
    "OTEL_EXPORTER_OTLP_PROTOCOL": "http/protobuf",
    "OTEL_EXPORTER_OTLP_ENDPOINT": "https://collector.example.com:4318",
    "OTEL_EXPORTER_OTLP_HEADERS": "Authorization=Bearer your-token",
}


async def main():
    options = ClaudeAgentOptions(env=OTEL_ENV)
    async for message in query(
        prompt="List the files in this directory", options=options
    ):
        print(message)


asyncio.run(main())
```